Kenji builds an MCP server for a museum's catalog entries. It has a tool called `edit_document`, and he wants a reformatting task to change the stored entry through that tool. His draft instructions describe the desired style but never mention the tool.

An MCP prompt, a pre-built set of instructions that the server returns to clients as messages, can name a tool directly in its text. A "format" prompt for converting documents to Markdown does this with a plain sentence:

```
Use the 'edit_document' tool to edit the document.
```

Kenji should add a line like that after his formatting rules. More broadly, anyone writing prompts for an MCP server should consider how each one will work with the server's tools and resources.